**`!restart` inside a thread (Claude Tag)**

`!restart`, when sent in a thread, replaces that thread's session. In Claude Tag each thread Claude takes part in has its own session, and the place you run the command picks which session is replaced.

```text
@Claude !restart
```

The fresh session rereads the thread. It keeps whatever is in the thread's messages and drops everything else that the old session was carrying.